**The organization label on a CMEK key**

The organization label is a key-value pair required on any Google Cloud KMS key used for Claude's customer-managed encryption keys (CMEK). Its key is `anthropic-org-<ORGANIZATION_UUID>` and its value is `true`, with the Anthropic organization ID written in lowercase in place of the placeholder. When creating a key in the Google Cloud console, it is entered through **Additional settings** and **Add label**. A key made earlier needs the label added before it can be used.